`narrative.md` and `metrics.md` serve different readers' needs in the working directory of an eval hill-climbing loop, which tunes a Claude-powered app against a fixed eval. The first is a running executive summary authored by the model. It is rewritten after every round and receives a final version when the loop ends. The second is a free-text rubric in markdown that explains what each metric means, and the full report viewer renders it.